To add a customer or a subscription in Stripe from Claude, or to change QuickBooks transactions by creating, importing, updating, recategorizing, voiding or deleting them, a user needs a plugin with write actions as well as reporting. Windsor.ai's marketplace listing offers both sets of actions in Windsor.ai for Finance.